Claude Code Analytics API responses leave out anyone who signed in to Claude Code with a Claude subscription plan. Pro, Max, Team and Enterprise are examples of such plans. The reason is attribution: usage under a subscription sign-in belongs to the person's claude.ai organization, while this Admin API endpoint returns only usage authenticated against a Claude Console organization.